Claude Setup on Windows accepts an `--exe` flag whose behavior changed in Claude Desktop v20.24353.0 (2027-01-05). Run as administrator with `--exe`, it no longer installed in three situations: in a scheduled task without a desktop, on another account's desktop, or as SYSTEM. The alternative is to run Claude Setup as SYSTEM without `--exe`, which installs the package for everyone.